**A full report without committing to anything**

Owen maintains a plugin for amateur astronomers. He would like to know everything that stands between his repository and a listing, but he worries that filling in the form sends the plugin off before he is ready.

The **Validate** button in the Claude plugin directory's developer portal runs every directory check against the repository and gives a report before anything is submitted. The portal is open to people who can submit plugins. Owen's steps are:

1. Open the developer portal at claude.ai/directory/manage and select **Submit new**.
2. When asked **What would you like to submit?**, choose **Plugin bundle**.
3. Enter the repository on the **Source** step.
4. Select **Validate**.

The report lists each finding with its result and, for many findings, a fix. Some findings come without a suggested fix.